**Benchmarking structured outputs on Claude Sonnet 5: run one is an outlier. Throw it out or average it in?**

Report it separately, because it measures something the other runs don't. On Claude Sonnet 5, as on Claude Mythos Preview and all models numbered 5.5 or lower, the Claude API compiles each structured outputs schema into a grammar. The first request with a particular schema waits for that compilation, which adds latency. The compiled grammar then goes into a cache, and the requests that follow are much faster.

So your first run shows the cost of a schema that the API has to compile, and the remaining runs show the cached case. If your benchmark tries several schemas, expect the extra latency once for each of them.